"Which machines are hurting us most?" is a question Anthropic's Claude for Manufacturing plugin answers in batch mode, ordering all machines by the pain they cause. For a single failure, it leads with safety implications, then lists probable causes in rank order alongside the least costly test that separates them. Its evidence is pre-failure sensor data, past repairs with technicians' closing notes, photos and the manufacturer's troubleshooting tree. A proposed change to preventive maintenance, meant to prevent recurrence, is drafted too. Both uses belong to the `breakdown-diagnosis` skill.